A ticket on the backlog of a freight-quote assistant reads: "Find a way to keep the socket open while we wait for Claude." The engineer who picks it up starts looking for a place to patch in low-level networking code.

That patch would duplicate existing behavior. The Anthropic Python SDK sets a TCP socket keep-alive option itself, in order to reduce the impact of idle connection timeouts on some networks. An idle connection timeout is a network dropping a connection that has been quiet for a period of time. A team that needs different behavior can override the setting by passing a custom `http_client` option to the client.

Keep-alive reduces the problem and helps on some networks, so it is no guarantee. For longer-running requests, consider the streaming Messages API, and avoid a large `max_tokens` value without streaming.